**Still on a 4.x model and wanting code-triggered summaries**

Applications on Claude Opus 4.8, Opus 4.7, Opus 4.6 or Claude Sonnet 4.6 can ask for a conversation summary through the Claude API's Messages API. The other supported models are Claude Opus 5, 5.5 and 5.6; Claude Sonnet 5, 5.5 and 5.6; Claude Haiku 5.5; Claude Fable 5, 5.1 and 5.2; Claude Mythos 5, 5.1 and 5.2; and Claude Mythos Preview. The feature is limited to select models and is in beta. It is called on-demand compaction and uses the `compact-2026-09-04` header.